**Removing fetch prompts in Claude Code, with or without opening the sandbox**

If you want Claude to fetch pages unprompted, decide first whether sandboxed commands should gain network reach as well. When they should be able to contact any host that the sandbox settings don't refuse, allow `WebFetch(domain:*)`, whose wildcard requires v2.1.172 or later. When their reachable hosts should remain exactly as they are, allow the tool by name alone, with no `domain:` part. That second choice is the bare `WebFetch` rule:

```json
{
  "permissions": {
    "allow": ["WebFetch"]
  }
}
```